With a single local Git repository chosen as the folder for a new Claude Desktop Code tab session, and the prompt box sitting in the middle of the window, branch and worktree controls become available. To reach them, open the second control under the prompt box, the Runs on menu, and look at the bottom for the Branch option and the Worktree switch.